**`capabilities.async_tools.supported` in the Models API**

`capabilities.async_tools.supported` is a value in the Models API that tells you whether a model on the Claude API supports async tools. Async tools are the Messages API feature in which your application answers a slow tool call immediately with a `"running"` status and sends the result later. Read the value in code to check a given model. To get the types for async tools, update to the latest version of the SDK.